**Q: Habit tells me to release my own resources first and call `super.close()` last. Is that the right order for a browser toolset driver?**

Reverse it here. When a driver for the Anthropic TypeScript SDK's beta browser toolset (`browser_toolset_20260801`) overrides `close()`, it should call `await super.close()` first. The `close()` method of the base class, `BetaAbstractBrowserToolset20260801`, waits for calls in flight, so your backend (the DevTools client or hosted browser API that reaches your browser) should be shut down only after it returns.

```ts
override async close() {
  await super.close(); // first: it waits for calls in flight
  await this.backend.close();
}
```

The tool runner never calls this method, so your own code must call `browser.close()` when you are done with the instance.